**Before requesting Voyage embeddings**

Whether embeddings will be requested with HTTP requests or with the official `voyageai` Python package, an account and an API key come first. The Claude Cookbooks embeddings guide from Anthropic lays out the order: register at dash.voyageai.com, which is Voyage AI's website, and obtain an API key. As a convenience, the key is then stored in an environment variable named `VOYAGE_API_KEY`:

```bash
export VOYAGE_API_KEY="<your secret key>"
```